An office administrator at a pediatric practice has been asked to finish the organization's HIPAA setup in Claude Enterprise. She opens Organization settings > Data and privacy, finds the right button, and can't click it because it is grayed out.

The button is Apply unified HIPAA configuration, and there are two things to check first. The person signed in must be the Primary Owner, because no one else can apply the configuration. That person's email address must also be verified. If she is an Owner who is only helping to prepare, the Primary Owner has to sign in and do it.

If both checks pass and the button is still grayed out, she should follow the message next to it, or contact the account team if the practice has one. A message saying to contact Anthropic Support means that the organization can't apply the configuration on its own.